**The word "important" as a review bar for Claude Sonnet 5**

"Important" is a qualitative term, and it is a poor way to set the bar when Claude Sonnet 5 is meant to filter its own code-review findings in a single pass. A concrete threshold, which names the kinds of problem to report and the kinds to omit, is what the prompt should give instead. For example:

```text
report any bugs that could cause incorrect behavior, a test failure, or a misleading result; only omit nits like pure style or naming preferences.
```